Someone who wants Claude's help with prospecting, outreach, managing a pipeline, preparing for calls or working out deal strategy can find a plugin for that work in the Claude marketplace. Those five kinds of selling work are the scope given in the plugin's listing. The plugin is called Sales, and its page is claude.com/marketplace/plugins/sales.